**Packaging remote and local MCP servers together**

A builder who has one MCP (Model Context Protocol) server reached over the web and another that runs on the user's machine does not have to choose between them when packaging for Claude. A plugin can hold only remote servers, only local servers, or a mix of the two. The local ones carry a limit, since they work in Cowork and Claude Code and not in chat.